Whether the user can answer without scrolling is the check Claude applies to the size of each batch of setup questions. The limit is 2–3 answerable prompts per turn, and bundling does not get around it, because a single question carrying 5 subparts is counted as 5. Structured tap-through questions are favored wherever they are possible. This batch-size rule is set by the cold-start-interview skill of the legal-clinic plugin, which lives in Anthropic's claude-for-legal repository on GitHub.